**Q: If I upgrade the healthcare plugin, do I lose the fraud-detection skill's downloaded data and past runs? I figured it all sits in the plugin folder.**

It doesn't sit there. The plugin install path is wiped on upgrade, so the fraud-detection skill in anthropics/healthcare keeps everything it fetches or generates outside it, at `~/.claude/data/healthcare/fraud-detection/`, with `data-cache/` and `out/` as subdirectories.

To move that state, override the parent directory with `$CLAUDE_HEALTHCARE_DATA`; each skill appends its own name, so this one uses `$CLAUDE_HEALTHCARE_DATA/fraud-detection`. The variable is resolved once at the start of a run:

```bash
export CLAUDE_HEALTHCARE_DATA="${CLAUDE_HEALTHCARE_DATA:-$HOME/.claude/data/healthcare}"
```